A developer building an agent host keeps a hand-edited spreadsheet describing each Model Context Protocol (MCP) server her product can connect to. She wishes servers described themselves in one agreed document that made them easy to find, and she wants to follow any work in that direction.

The MCP Server Card working group fits. Its focus is discovery of MCP servers through a standardized Server Card document. David Soria Parra and Sam Morrow Drums lead it, and its Discord channel is `#server-card-wg`. It is a different group from the Registry working group, which builds and maintains the official MCP Registry. For the standardized document that supports server discovery, Server Card is the group whose charter she should read.